An infrastructure lead shares a Kubernetes namespace among several groups and asks what a finished binder design run will leave behind, and whether tidying up could touch someone else's work. Route B of Anthropic's Binder Gauntlet guide, where Claude Code submits GPU steps as cluster batch jobs, ends with a clean-up step.

The user asks Claude to remove what it created for that run. According to the guide, Claude removes only objects that carry the run's labels, and removes them by name. It keeps the work volume until told otherwise. The guide also says that during a Route B run, Claude copies the tables and selected models from the work volume back to the working folder as the run progresses, so those outputs arrive locally along the way.